Turning an eval run directory into an HTML report takes two components in Claude Platform's hillclimb tooling. One of them copes with the shape of the files on disk and is called the adapter. The other generates `report.html` and is called the renderer. They meet at a single point, a file named `state.json`. A developer who wants to know what data the hillclimb renderer receives should look at that file, since it is the sole handoff between reading a run and drawing its report.